A trivia host published a scoreboard artifact from a Claude chat, and it holds a season of saved scores. He plans to take it offline over the summer and bring the same link back in autumn.

That plan won't work with a published chat artifact, the legacy kind that shows "Publish" on Free, Pro, Max, and Ultra plans. Clicking "Unpublish" does revoke access, but it's a one-way step. An artifact can't be published again after it's unpublished, so sharing it later means creating a new artifact.

The saved scores are at stake too. Unpublishing permanently deletes any personal and shared storage data that the artifact used. If he wants this scoreboard and its scores in autumn, he needs to leave it published.